Refusal fallbacks on the Claude API are opt-in. Leave them out, and a refused request simply stops. Add the server-side `fallbacks` parameter (beta), and a policy decline makes the API re-run the same request on the fallback model inside the same call. Code targeting Claude Fable 5.2 (`claude-fable-5-2`) should include the parameter by default. The Batches API rejects it. It is unavailable on Amazon Bedrock, Vertex AI and Microsoft Foundry and is not listed for Claude Platform on AWS; on those platforms, register the client-side `BetaRefusalFallbackMiddleware` on the client.